Two colleagues at a logistics firm have different frustrations. A chief of staff gathers notes from several places before each meeting and then builds the same documents by hand. A finance analyst needs each quarter's analysis done exactly as the last one was.

Both tasks suit skills, the reusable procedural knowledge that teaches Claude how to do something. Anthropic's article "Extending Claude's capabilities with skills and MCP servers" (December 19, 2025) lists these cases among those where skills work best. One is multi-step workflows involving tools, such as meeting prep that pulls from multiple sources and then creates structured documents. Another is processes where consistency matters, such as quarterly financial analyses that must follow the same methodology every time, or compliance reviews with mandatory checkpoints.

Anthropic's reasoning is that a skill defines the sequence explicitly. Each colleague would write out their steps, in order, as a skill.